**Security researcher here. Can I publish a deliberately malicious proof-of-concept server to the official MCP Registry if it's clearly labelled as research?**

You can't. The Terms of Service for the official MCP (Model Context Protocol) Registry bar developers from sharing malicious or harmful content such as malware, and the ban holds even when the sharing is in good faith or for research purposes.

The same set of prohibitions rules out any action intended to introduce viruses, worms, defects, Trojan horses, malware or other destructive items. Interfering with or disrupting the Registry, or its associated servers and networks, is also forbidden. So is defaming, abusing, harassing, stalking or threatening other people.